Members of a car-sharing co-op get booking help from a chatbot that runs on Microsoft Foundry (hosted on Azure). When a message is declined, the bot apologizes and stops. The developer would like another Claude model to try, and is considering Claude Opus 5.6 or a Fable model for the rebuild.

Client-side fallback fits the goal. It is SDK middleware that is added once to the client and retries a refused request on the next model in a list. On Microsoft Foundry (hosted on Azure), it is in beta on the Messages API for just five models: Claude Opus 5.5, Claude Opus 5, Claude Sonnet 5.6, Claude Sonnet 5.5, and Claude Haiku 5.5.

Claude Opus 5.6 and the Fable and Mythos models are listed for Microsoft Foundry (hosted on Anthropic), not for the Azure-hosted option, so the rebuild should use one of the five.